# Choosing an egress mode: `publicInternet` or `fqdnGke`

The `cma-sandboxes` Helm chart, which installs Claude Managed Agents (CMA) self-hosted sandboxes on Kubernetes, controls outbound traffic with `egress.mode`.

**Off GKE there is no choice.** `publicInternet` is the only mode on other platforms. Adding a stricter NetworkPolicy does not tighten it, because Kubernetes admits traffic when any policy allows it.

**`publicInternet`, the default,** gives a sandbox cluster DNS and the public IPv4 internet. Its `cma-sandbox-internet` policy excludes 10/8, 172.16/12, 192.168/16, 100.64/10 and the link-local range of the metadata server, and `cma-sandbox-baseline` allows DNS and inbound traffic from the dispatcher alone. On `gke`, `gke.serviceCIDR` (default 34.118.224.0/20) is denied as well. These policies are the entire allowance, since the controller's managed policy is turned off.

**`fqdnGke`** requires GKE with Dataplane V2. It drops the internet policy and opens port 443 on each host in `egress.fqdnGke.hosts`. That list needs the CMA server's host (`api.anthropic.com`, unless you use a custom base URL) and every host the agents' commands contact, such as a package index or git host. Pick it for sessions that handle sensitive data, because a prompt-injected agent can send what it reads to any reachable address.

Weigh its limits first:

- It restricts destinations, not content and not name lookups. Code in the sandbox can pass data out inside DNS queries to whoever runs a chosen domain's name server.
- It excludes no internal ranges and trusts each listed name's DNS, so list only hosts whose DNS you trust.
- It matches by hostname, so a connection to an IP the sandbox never resolved, or to an address a permitted name resolved to earlier, is not matched.

**IPv6 does not affect the decision.** The chart closes IPv6 egress entirely and offers no setting to open it, because a cluster's IPv6 ranges are usually global addresses that a fixed except list cannot name.